An incident review tool pastes huge server logs into a prompt and posts Claude's write-up to the team channel. Since the move from Claude Opus 4.1 to Claude Opus 5.6, an occasional write-up ends mid-sentence, although the request succeeded.

The response's stop reason, the field that says why generation ended, identifies these cases. Claude Opus 5.6 accepts a request if its input fits the context window, and a response that then fills the window stops with `model_context_window_exceeded`. Claude Opus 4.1, without the `model-context-window-exceeded-2025-08-26` beta header, returns a 400 error when input plus `max_tokens` exceeds the window, so older code may lack this check.

In the Python SDK, the check follows the Messages API call:

```python
response = client.messages.create(...)

if response.stop_reason == "model_context_window_exceeded":
    # Handle context window limit appropriately
    pass
```

Inside that branch, the tool could hold the post and retry with a shorter log excerpt.